**What Claude Code's inference URLs look like at a gateway**

Claude Code posts inference requests to `/v1/messages?beta=true`, with `?beta=true` appended, so the complete URL a gateway receives is longer than the endpoint name. For Google Cloud's Agent Platform, a suffix such as `:streamRawPredict` does not stand alone; it comes at the end of the publisher model path, giving `/projects/{project}/locations/{location}/publishers/anthropic/models/{model}:streamRawPredict`. Given these shapes, the routing rule for an LLM gateway serving Claude Code is to compare the request path rather than the whole URL.